A school district's timetable builder runs in two places. One version calls Claude Opus 5.6 through the Messages API and tells it how many tokens a whole scheduling job may use. A second version is moving to Claude Managed Agents, and the developer cannot find the same setting there.

The setting is a task budget, an advisory token allowance for a full agentic loop. It is a beta feature of the Messages API and needs a supported model, such as `claude-opus-5-6`, and the `task-budgets-2026-03-13` beta header. In the Python SDK, the header goes in `betas=["task-budgets-2026-03-13"]` and the budget goes in `output_config.task_budget`.

Claude Managed Agents does not offer task budgets, and neither do Claude Code or Cowork. The Managed Agents version of the timetable builder caps its spend with session budgets instead.